To protect a file that must stay secret on a machine that runs Claude Desktop Code sessions, store it where the user's operating system account has no read access. The app's own controls aren't enough by themselves for this purpose. That warning covers three of them: the sandbox that limits shell commands, the `blockReadsOutsideWorkingDirectories` key that limits reads beyond the session's folder and allowed roots, and `Read(…)` path rules listed in `disabledBuiltinTools`. Administrators shouldn't treat any one of these as the sole safeguard.